`CLAUDE_CODE_DISABLE_ARTIFACT` is the Claude Code environment variable that switches off the Artifact tool, the tool that publishes session output as a private web page on claude.ai. Set it to `1` to apply it. After that, no settings file is able to turn the tool back on. A settings file offers its own route for disabling the tool: set `enableArtifact` to `false`. The `disableArtifact` key also works, but it is deprecated.

```bash
export CLAUDE_CODE_DISABLE_ARTIFACT=1
claude
```